Calculator tools are the means by which the end-to-end suite of the Claude Agent SDK for Python checks its integration with MCP, the Model Context Protocol. According to the e2e-tests README, the permission system is covered by `test_tool_permissions_enforced` and the use of several tools in sequence by `test_multi_step_calculation`. Four more tests take one operation each: exponentiation in `test_power`, square roots in `test_square_root`, division with decimal results in `test_division`, and the add tool in `test_basic_addition`. The README places all six in the file `test_mcp_calculator.py`.